A plant manager wants one link to open each morning, without hunting for a new report. In the Claude for Manufacturing plugin, the Operations and Quality command-center pages (the summary pages that runs feed) are live dashboards. A live dashboard is published to the user's Claude artifact store on the first run, then updated in place at the same URL on every later run, following the plugin's file `live-dashboard.md`. The manager can keep returning to that URL. Since the plugin treats Microsoft 365 as read-only by default, the manager might ask whether publishing breaks that rule. It does not, because the artifact store is the user's own Claude account. It is not M365 and it is not a system of record.